`reference/adapt-prior-model.md` is loaded at Steps 4 and 7 of `design-space-explore`, a Claude for Manufacturing skill that creates variants of an existing Autodesk Fusion model. The file covers a four-part procedure: open the base model, save it as new, apply the changes, and confirm that the base is untouched. The base model is the engineer's original design, which the skill never modifies in place.